A developer at a specialty coffee importer is modeling Claude security sign-offs as a state machine and needs the exits from "active" that apply to every setting.

The sign-offs are attestations on the Security posture page in claude.ai, each a person's recorded statement about a control (a recommended setting or practice). Whatever kind of control it is, two exits apply. Someone changes or clears the attestation, or the end date in `review_date` arrives. That date falls 90 days after the save, unless the person chose to save without one.

A change or a clear appears as an activity in the Compliance API's Activity Feed. An automatic ending appears only sometimes, so the model shouldn't wait for an activity at `review_date`. Further exits exist: a changed current value on automatic and information-only controls, and a passing check for accepted risks on some automatic controls.